**Q: Before I add a digest, how do I see what Claude already has scheduled in this Slack channel? I asked inside a thread and the list looked short.**

Checking first is worthwhile, because Claude Tag's routines (its scheduled jobs) are channel state and someone else may have set one up already. The plain-language check is:

```text
@Claude what routines do you have set up in this channel?
```

The short list has an explanation. Asked in plain language from inside a thread, Claude lists that thread's routines first and may leave out the rest of the channel's. From inside a thread, send this instead:

```text
@Claude !scheduled
```